An HR coordinator sends IT a list of last month's leavers and asks for confirmation that each one was taken out of the organization. The IT lead has been checking the member list name by name.

A quicker route is the Compliance API. The `org_user_deleted` activity records that a user was removed from an organization, and `GET /v1/compliance/activities` can be filtered to it:

```
GET /v1/compliance/activities?activity_types[]=org_user_deleted
```

Each activity identifies the person in up to two ways. `deleted_user_id` is the tagged ID of the removed member, such as "user_01HX...". `deleted_user_email` is that member's email address, when known. Since the address is not guaranteed, matching on email alone can miss someone, and the IT lead falls back on the ID for those rows. Both fields are optional and nullable.